Coordinating several subagents from a script, such as one that lists route files and others that audit each file, is the job of a workflow in a Claude Code plugin. The JavaScript body can call `agent()` and `pipeline()`, and it follows a block that names and describes the workflow:

```javascript
export const meta = {
  name: 'audit-routes',
  description: 'Audit every route handler for missing auth checks',
}
```

With that name, in a plugin called `my-plugin`, it is run with `/my-plugin:audit-routes`. The `.js` file belongs in the plugin's `workflows/` folder.